"A reader who verifies everything verifies nothing" is the reasoning behind splitting model-knowledge citations into tiers in a legal launch review. One blanket "verify" tag would hide where the real checking lies, so Claude is told to choose among `[settled]`, `[verify]` and `[verify-pinpoint]`, to put a source tag on every citation, and never to strip or collapse those tags. The instruction appears under the heading source attribution tiering in the launch-review skill of the product-legal plugin, in Anthropic's claude-for-legal repository.